**Q: Our Bitbucket server is internal, and Claude Code's `/ship` fails with "because it doesn't trust the server's certificate." How do I get Claude Code to accept it?**

This message, `because it doesn't trust the server's certificate`, can appear for a self-hosted GitLab or Bitbucket server, and it is a sign that Claude Code can't use that server's web API yet. One example cause is that your company's own certificate authority (CA) signed the server's certificate.

In that case, set `NODE_EXTRA_CA_CERTS` to the CA's file, then restart Claude Code. The restart is part of the fix, so don't skip it after setting the variable.